**Where do shared code and environment settings go in the advanced plugin example?**

In `enterprise-devops`, the advanced Claude Code plugin example from the plugin-structure skill in Anthropic's plugin-dev plugin, reusable code goes in `lib/` and configuration goes in `config/`.

The `lib/` directory has three parts. Core holds common utilities for logging, config and auth. Integrations connects to external services: Datadog for metrics, PagerDuty for alerts and Slack for notifications. Utils contains helper functions for retry and validation.

The `config/` directory has two parts: environments, for per-environment settings, and templates, for reusable deployment templates. Sample paths from the tree:

```
lib/core/logger.js
lib/integrations/pagerduty.js
lib/utils/retry.js
config/environments/production.json
config/templates/deployment.yaml
```